**Q: We run Claude Code through Google Vertex. I figured the BAA we signed with Anthropic follows Claude wherever we buy it. Does it?**

It doesn't. Anthropic's Business Associate Agreement (BAA) doesn't apply to services purchased through a third-party cloud provider. Claude Code through a third-party API (Google Vertex only) with standard retention can access Covered Models, the models such as Claude Fable 5 that require 30-day data retention. That configuration is still not an Eligible Service under Anthropic's BAA. To learn what coverage you have on Google Vertex or another third-party cloud platform, contact both your cloud provider and your Anthropic account team.